**I may have stored the wrong connect token for our Claude Enterprise MCP tunnel. What shows that Anthropic accepted it?**

The tunnel client logs `relay authenticated` when Anthropic accepts the connect token. On a Kubernetes install, search for it like this:

```bash
kubectl -n mcp-tunnel logs -l app.kubernetes.io/component=gateway -c tunnel-client --prefix --tail=-1 |
  grep -E "relay authenticated|at capacity"
```

The pattern looks for two strings, one you want and one you don't. The `relay authenticated` lines should list your route names, so compare them with the routes you expect. No `at capacity` line should appear. Output that differs from this needs troubleshooting before you continue. A passing result covers the connection only, since proving the tunnel domain and certificate correct takes a real tool call through a connector.